The earnings-analysis skill, part of the earnings-reviewer plugin in Anthropic's financial-services repository, lists several places to get an earnings call transcript. One is the company's investor relations site, since some companies post transcripts there directly. Another is Seeking Alpha. AlphaStreet and Motley Fool are named as alternative sources. When the transcript is not yet available, the skill tells Claude either to listen to the webcast replay or to note that the transcript has to be waited for.